**What to settle with the user after looking up a public study**

A public GEO/SRA study may contain several data types, and in that case someone has to choose which subset of samples to download. The suggested genome and nf-core pipeline also need the user's agreement. Claude is instructed to get both confirmations after fetching the study info and before moving on to the environment check. The instruction comes from Step 0 of the `nextflow-development` skill in the Bio-Research plugin of Anthropic's knowledge-work-plugins repository.